**`auth.type` in the Claude Tag API**

The `auth.type` field names the kind of credential being added to a Claude Tag bundle, and that type's fields sit beside it inside `auth`. The Claude Tag API (beta, Claude Enterprise plan) can create four types: `bearer`, `basic`, `gcp_service_account_key` and `oauth2_jwt_bearer`. Other types, OAuth sign-ins among them, are read-only in the API. They can be listed there, but adding, changing and deleting them happens in claude.ai.

```json
"auth": {
  "type": "bearer",
  "headers": [{"name": "Authorization", "value": "Bearer $BILLING_API_KEY"}]
}
```